A cap chosen on the day of approval isn't permanent. Acme's Admin might approve an app with a monthly spend cap of $200 USD and find a few months later that the amount no longer fits. Acme can then set a different cap, or end the arrangement by unlinking the app. With Linked billing, the Claude API beta in which Acme's Claude organization pays for the app's usage, both actions are on the Linked platforms page: https://platform.claude.com/keys/linked-platforms.